A wedding-planning assistant has outlived several Claude models. Every quirk of every model left a sentence behind, some in the system prompt, some in the descriptions of the venue-search and guest-list tools, and some in its skills. Nobody remembers which sentences still matter.

This buildup is normal, because each Claude model generation responds to prompts differently, and text written for a retired model stays until someone removes it. The fix is a prompt audit against the model that is running now. It is a free win: spend drops and quality does not. In Claude Code, the audit is one command from the Claude API skill:

```text
/claude-api prompt-audit
```

The team repeats the audit whenever it changes models. Tool descriptions and skills are worth auditing along with the prompt, since the same stale patterns tend to appear there.